Sofia built a strict gateway that returns an error to every caller missing from its allow list. When she tries to connect it for Claude in the console, the connection check fails on a request from an agent she doesn't recognize.

That request is part of setting up Claude Tag's Federated agent access. The console's connection check for a gateway presents an identity token for a reserved test agent in the organization. Its subject, the token's `sub` claim, appears in the **Connect a gateway** dialog as the **Control subject**.

The gateway has two obligations toward this token. It must answer with a 2xx status so the check can pass, and it must grant that subject no access. Sofia takes the **Control subject** from the dialog and adds a case that returns a success status for it without reaching any internal system.